**Q: "The last run didn't start because its environment couldn't be found or used." Where do I look?**

Check which cloud environment the Claude Code scheduled task points to. A cloud environment controls the task's network access, environment variables, and setup scripts. On the task's detail page, open the menu next to its name, select **Edit**, and find the cloud environment selector.

If the selector reads **Unavailable environment**, that environment was archived or is no longer available to your account. Choose another one there and save your changes.

If it reads anything else, retry with **Run now** on the detail page, or pick another environment in the selector and save. The warning under **History** clears once a later run starts.